**Finding out what has been uploaded**

After many uploads, a Ruby application may need an inventory of what it holds in the Claude Files API, for example to print one line per stored file. The Anthropic Ruby SDK produces that inventory with `client.files.list`, and `auto_paging_each` can be used with it to move through the results one file at a time. Install SDK 1.64.0 or newer for this, and leave out any beta header, because the Files API is no longer in beta.